Claude Code supports installing and managing plugins from the command line. A plugin packages skills, MCP connectors, commands, and agents so that they can be added to Claude as one unit. The command line is a separate route from the Plugins page in claude.ai and the Claude desktop app, and Claude Code's own marketplaces have a separate auto-update setting. Note that a plugin's agents and hooks can run commands on your computer when Claude Code runs there.